The error sub-range `-32020` to `-32099` is reserved for the Model Context Protocol (MCP) specification, which alone defines its codes. Implementations MUST NOT emit a code from it that the specification has not defined, and MUST use defined codes only with their specified meanings. Version 2026-07-28 defines three:

| Code | Name |
| - | - |
| `-32020` | `HeaderMismatch` |
| `-32021` | `MissingRequiredClientCapability` |
| `-32022` | `UnsupportedProtocolVersion` |